Searching for a plugin across several marketplaces in a third-party (3P) deployment of Claude Desktop became a single step on 2026-07-14. Version 1.21459.0 tagged plugins with their originating marketplace, which allows filtering when an organization has more than one marketplace set up. It also provided one view covering all configured marketplaces: the All tab in organization plugins.